Before letting any assistant near her research files, Priya, a graduate student, duplicates the entire directory by hand. Her worry is simple: she asks for a cleanup, the request is understood differently than she meant it, and she only finds out after her files have been altered. What she wants is a look at the intended steps first.

Claude Cowork includes that opportunity. It is the product in which a person hands off a complete task to Claude, which works directly with files on the computer, connected tools and the browser. For a delegated task, the user can review Claude's plan before Claude makes changes on the machine. Priya delegates the cleanup in Claude Cowork, then reads the plan and compares it with what she had in mind, ahead of any change to her files.